**Q: I exported `ANTHROPIC_GOOGLE_CLOUD_PROJECT` and `ANTHROPIC_GOOGLE_CLOUD_WORKSPACE_ID`, but the `ant` CLI I installed a while back gives an authentication error. It works on my coworker's equally old install, so his requests must be reaching Claude Models on Google Cloud (Anthropic managed), right?**

Not necessarily. An `ant` CLI version without support for Claude Models on Google Cloud (Anthropic managed) ignores the `ANTHROPIC_GOOGLE_CLOUD_*` variables. It then does one of two things: it sends the request to the Claude API using any other credential you've set up, or it fails with an authentication error. If both installs lack support, your error fits the second outcome, and your coworker's success could be the first, with his requests going to the Claude API. Both of you should install or update `ant` to the latest version.